`invalid_request_error` is what the Claude API returns when `tool_choice` names a tool whose `allowed_callers` leaves out `"direct"`. The situation arises with programmatic tool calling, where Claude invokes tools from code through the code execution tool (version `code_execution_20260120` or later). Two fixes exist. Add `"direct"` to the `allowed_callers` of the named tool, or take the tool out of `tool_choice` and let Claude reach it from code.